An import that won't resolve has stalled work on a school-bus route explainer written in Java. The developer already imports `com.anthropic.models.EnforcedSpendLimitReachedException` for the Claude API's monthly spend cap. For a second error code, she guessed that its class sits in the same package.

The guess isn't safe. In the Claude API SDKs, each error code has a class or constant named after it, but classes for other codes might live in other namespaces. `com.anthropic.models` is where this one Java class sits, just as `Anthropic.Models` holds the C# counterpart, `AnthropicEnforcedSpendLimitReachedException`.

To locate the second class, she gets its name from the doc comment of the method she calls, which lists the class or constant for each code the method can return. Searching the SDK's source for that name reveals its namespace. She then places its branch ahead of broader ones, using the latest SDK version.